The clinical-trial-protocol skill in Anthropic's anthropics/healthcare repository states that an IND (investigational new drug application) is required for all investigational drugs and biologics, across all pathways. It marks this as the key difference from devices: a non-significant-risk (NSR) device study under the IDE pathway needs IRB approval only, but drugs have no "NSR exemption" equivalent. According to the skill, the IND must be submitted before Phase 1 clinical trials are initiated, and a 30-day FDA review period precedes the start of the study.